**Asking Claude About Your Terminal in VS Code**

On December 13, 2026, Anthropic's Claude changelog published an entry titled "Ask about your VS Code terminal." It announced that people using the Claude extension for VS Code can now ask Claude why a build failed without first copying the terminal output into their prompt.

The feature gives Claude two kinds of information about the editor. The first is the set of commands a user has recently run in VS Code's integrated terminal, the terminal panel built into the editor, together with the output those commands produced. The second is the list of files the user currently has open in editor tabs. A question about either one can go straight into the extension's chat panel.

The typical case is a broken build. A developer runs a build in the integrated terminal, sees it fail, and types "why did my build fail?" into the chat panel. The step of selecting the error text and pasting it into the message is no longer needed.

The capability does not reach every installation. Anthropic states that it is not available in some setups, and names two examples: when the extension uses a third-party provider, and when telemetry is turned off.